The breakpoint sequence 1h hit, 1h miss, 1h miss, 1h miss, 5m miss illustrates mixed-TTL billing in Claude prompt caching, where one request uses both lifetimes. Tokens up to the first breakpoint (position `A`, the last hit) are cache reads. Tokens from there to the last 1-hour breakpoint (`B`) are 1-hour writes, and tokens from `B` to the 5-minute breakpoint (`C`) are 5-minute writes. When every breakpoint misses, `A` is zero, so the cached prefix consists only of 1-hour and 5-minute writes.